Users sometimes open a protocol request with a large amount of material, such as an investigator's brochure, technical specifications or preliminary data. So that later phases can draw on this material, the clinical-trial-protocol skill (anthropics/healthcare, Anthropic's GitHub repository) has Claude save it in a dedicated field of `intervention_metadata.json`, named `initial_context`. Short replies to the core questions do not qualify; in that case Claude is told to leave the field out or give it an empty string.